At ten to five each afternoon, a design agency's account manager gets a calendar reminder to write up the day's progress for a client website build. On busy days he skips it, and the team starts asking him for updates.

Claude Tag can take over that write-up. A single Slack message in the project channel sets up a digest that posts every weekday:

```text
@Claude every weekday at 5pm, post a project digest: what moved today, what's blocked, and what hasn't been touched in three days.
```

The message carries the schedule, the time, and the three sections that each digest should contain. Claude draws on channel history and on any trackers connected to the channel, so the account manager no longer compiles anything by hand.